While prototyping a C# chatbot for her school's timetable, Amara pasted her Anthropic API key straight into `Program.cs` as a string. She now wants the key out of the code while the program can still read it.

Her chatbot is a Model Context Protocol (MCP) client, a program that connects Claude to the tools on an MCP server. The C# MCP client tutorial (.NET 10.0 or higher) keeps the key in .NET user secrets. From the project folder she runs two commands in this order, substituting the key she got from the Claude Console:

```bash
dotnet user-secrets init
dotnet user-secrets set "ANTHROPIC_API_KEY" "<your key here>"
```

The program picks up the stored value once its configuration includes user secrets:

```csharp
var builder = Host.CreateApplicationBuilder(args);

builder.Configuration
    .AddEnvironmentVariables()
    .AddUserSecrets<Program>();
```

She then replaces the pasted string with `builder.Configuration["ANTHROPIC_API_KEY"]`.